Two alerts reach the on-call developer of a ski resort's lift-ticket chatbot in one week. On Monday the TypeScript service died at startup. On Thursday it started normally, but calls to Claude came back with status 403. She wants to know whether these are the same bug.

They are different bugs, and on Claude Platform on AWS (Anthropic-operated API access through AWS) the point of failure separates them. If the AWS region or the `workspace_id` is missing, `new AnthropicAws()` throws during construction and no request is sent, so Monday's fix is setting `AWS_REGION` and `ANTHROPIC_AWS_WORKSPACE_ID`. Thursday's 403 shows that a request reached the server. She should check whether the `workspace_id` is wrong and whether the AWS principal making the call lacks an IAM action. The `ant` CLI is an exception: a missing workspace ID doesn't throw there, so confirm it with `ant auth status`.